After each automated refactoring run, a release engineer searches his build machine by hand for the separate checkout where a helper agent left its changes.

The Claude Agent SDK for Python reports that location. The built-in `Agent` tool can run a subagent with `"isolation": "worktree"`, which isolates the subagent's changes in a worktree. If Claude Code kept that worktree, the tool's output with `status` set to `"completed"` includes `worktreePath`, the place to find it. A second key, `worktreeBranch`, names the worktree's branch when Claude Code created the worktree with git. Each key is omitted when it doesn't apply, so he should read them from `UserMessage.tool_use_result` with `.get()`.

```python
def find_changes(result: dict) -> None:
    if result["status"] == "completed" and result.get("worktreePath"):
        print("Worktree:", result["worktreePath"])
        print("Branch:", result.get("worktreeBranch"))
```